To look back at an AI phone agent's calls, a Claude user can see the status of a call, read its transcript, check its grade, get a link to the recording, or export calls. Tools named `get_call_transcript`, `get_call_grade`, `get_call_audio_url`, `export_calls` and `get_call` serve this kind of review, and all five are part of the ThunderPhone connector listed in the Claude marketplace.